**Q: `availableModels` in our Claude Code settings used to grey out models in Claude Desktop's Code tab. Now it doesn't. We also set `inferenceModels`. What changed?**

Claude Desktop v5.11492.0 (2026-11-12) changed the Code tab's model menu for third-party deployments, those that use the organization's own model provider. When `inferenceModels` is set, an `availableModels` list in a Claude Code settings file no longer greys out models. It doesn't matter whether that file is a managed one or not.

There is one exception: the change doesn't apply when Claude Code's managed settings name a policy helper. In that case, `availableModels` can still grey out models in the menu.